The memory tool, which Anthropic added to the Claude Developer Platform on September 29, 2025, stores information in files outside the context window. According to Anthropic, it allows agents to do three things: build up knowledge bases over time, maintain project state across sessions, and reference previous learnings. Agents can do all three without having to keep everything in context.